**Q: Suppose a non-lawyer gets to the signing step in the claude-for-legal vendor review and admits no attorney has looked at it. What happens then?**

Anthropic's vendor-agreement-review skill in the claude-for-legal repository has Claude generate a 1-page brief to bring to an attorney. It covers the counterparty, the contract value, the issues found and how they resolved, any risk the lawyer accepted, and what to ask the attorney before the envelope goes out. For someone who needs to find a legal professional, it points to a professional regulator for a referral service: the state bar in the US, the SRA or Bar Standards Board in England & Wales, the Law Society in Scotland, NI, Ireland, Canada or Australia, or the jurisdiction's equivalent.